**Four outcomes for an organization with committed Claude capacity**

- Tokens within the commitment add zero cost, at discounted and at list prices alike.
- The commitment fee is billed on its own and is missing from the analytics figures.
- Web search on committed requests incurs the standard rate.
- Overflow past the committed capacity gets standard-tier service and standard-tier pricing.

These rules describe how a Priority Tier commitment is reflected in the `amount` and `list_amount` fields of Claude Platform's Usage and Cost Analytics API (beta), which reports spend through `GET /v1/organizations/analytics/cost`.